Jonas, a developer at an investment firm, is setting up an agent session in which nobody will have a spreadsheet program running. He still needs an Excel workbook at the end, and he wonders how that can work when there is no open workbook to edit.

The Model Builder plugin in the Claude marketplace is described as building financial models live in Excel, but it also includes a skill for Jonas's case: `xlsx-author`. This skill produces a .xlsx file on disk instead of driving a live Excel workbook. That mode is called headless, meaning it does not operate an open application. `xlsx-author` is intended for managed-agent sessions with no open Office app, which is the setup Jonas has. The result of his session is a saved .xlsx file.